**`ZOOM_VIDEO_SDK_KEY` and `ZOOM_VIDEO_SDK_SECRET`**

`ZOOM_VIDEO_SDK_KEY` and `ZOOM_VIDEO_SDK_SECRET` are the two `.env` keys that Video SDK RTMS mode requires, according to the RTMS reference in the partner-built Zoom plugin for Claude (anthropics/knowledge-work-plugins). The key is used for RTMS with Video SDK sessions, while the secret is used for Video SDK session authentication and signing. Zoom Marketplace shows both under the Video SDK app credentials.

```
ZOOM_VIDEO_SDK_KEY=
ZOOM_VIDEO_SDK_SECRET=
```